`subscriptions/listen` is not limited to one active use per client. In the Model Context Protocol (MCP) specification version 2026-07-28, a client MAY hold multiple subscriptions concurrently, for example one listening for tools-list changes and another for resource updates. Each is identified by the JSON-RPC request ID of its own `subscriptions/listen` request. Every notification carries that ID in `io.modelcontextprotocol/subscriptionId`, which lets the client demultiplex them, meaning sort each notification to the right subscription.